Claude entering a new context window midway through a long task needs to know where it may work, what has already happened, and whether the basics still function. A prompt can answer each need with a direct order. Calling `pwd` and limiting reads and writes to that directory sets the location. Reviewing the notes in `progress.txt`, the test record in `tests.json` and the git logs recovers the history. Running a fundamental integration test by hand comes before any new feature. These are prescriptive startup instructions for a fresh window.